A developer running a recipe-planning chat app starts getting a 400 from the Claude API: "The block is bound to a different conversation." She has forty messages of history and no idea where to look.

The error means a thinking block failed the prefix check, which confirms that the content before the block is unchanged since Claude produced it. Her code's change sits before the first block the API names, so later messages can be set aside during the search.

The rest of the message often helps too. Where the API can tell, it names what changed: `system`, `tools`, the first message or block that differs, content that is missing or new, or an earlier thinking block that is missing or out of order. She can read that sentence while debugging, but her code shouldn't match on it, because its wording can change.